`Context` is an object that FastMCP, the high-level framework in the official MCP Python SDK, can inject automatically into tools, according to Anthropic's mcp-builder Python guide (`skills/mcp-builder/reference/python_mcp_server.md` in `anthropics/skills`). It gives a tool logging, progress reporting, resource reading and user interaction. A tool receives it by importing the class and declaring a `ctx: Context` parameter.

```python
from mcp.server.fastmcp import FastMCP, Context

mcp = FastMCP("example_mcp")

@mcp.tool()
async def advanced_search(query: str, ctx: Context) -> str:
    '''Advanced tool with context access for logging and progress.'''
```